**Stopping a brand or disconnecting an account in Subtotal: For Shoppers**

Subtotal: For Shoppers, the Claude marketplace plugin that connects Claude to a shopper's linked retail accounts, offers two ways to cut off access. The user can stop a brand from receiving an account's purchases, or the user can disconnect the account itself. Neither happens immediately on request: the plugin's listing says, "Claude asks you to confirm these first."